One request per 24 hours is the most an organization on Claude Models on Google Cloud (Anthropic managed) can send when asking for higher rate limits through the Claude Console form. The answer arrives at the contact email address entered on that form, once Anthropic Support has reviewed it. The form opens from **Request higher limits** on the **Rate limits** page.